Mei wrote careful, friendly rejection messages for her library catalogue tool, yet the assistant calling it behaves as though it never read them. Her server logs confirm that the messages are being sent.

The cause is the channel she chose. Model Context Protocol (MCP) tools can report a failure as a Protocol Error (a standard JSON-RPC error) or as a Tool Execution Error (a tool result with `isError: true`). According to MCP proposal SEP-1303 (created 2025-08-05, Final), the MCP client catches Protocol Errors at the application level, and only Tool Execution Errors are forwarded back to the model. A response like this never reaches it:

```typescript
error: {
  code: -32602,
  message: "Invalid params"
}
```

Mei should move her text into a `result` whose `content` carries the message and whose `isError` is `true`. The current MCP specification is authoritative over SEP-1303, which is kept as a historical record.